After copying its configuration to a new server, a service that calls Claude in Microsoft Foundry with an API key starts receiving `Invalid API key`. The developer needs the correct key to hold against the copied value, and the same comparison applies to `401 Unauthorized`. The Foundry portal displays it: under **Build** > **Models**, each deployment has a **Details** tab where the API key can be found.